A Go developer at a freight-quoting startup split the agent runner in two: one program picks up jobs and another executes them. Since then, jobs that use saved customer notes fail with `ErrSessionMemoryNoToken`.

In Claude Managed Agents (beta), this Go error corresponds to the self-hosted worker log line `the work item carried no sessions token`, and the work item fails. Each work item has a per-session `secret` (`Secret` in Go and C#), and it did not reach the worker. There are two possible causes: your code did not forward it, or memory stores on self-hosted sandboxes are not enabled for your organization.

The fix to try is forwarding the work item's secret to the worker that runs the session. If a worker that both polls and runs sessions in one process still logs the message, contact support.